**Q: New to Claude Code here. When would I actually want `low` or `medium` effort rather than something higher?**

Pick `low` for quick exchanges where you review each result yourself. Brainstorming, a first sketch, and a small change like a rename all fit.

The role of `medium` depends on the model's default level. On Opus and Sonnet models that default to `medium` (Opus 5.5 and later, Sonnet 5.5 and later), it suits day-to-day engineering work with a clear scope, such as implementing a new feature. On models with a higher default, such as Opus 4.7 with its `xhigh` default, `medium` is for cost-sensitive work that can trade off some intelligence.

Effort levels in Claude Code trade token spend against capability, so check your model's default before deciding what `medium` means for you.